**What to skip when migrating message code in Go and Java (Claude API version 2026-10-21)**

Part of a migration is knowing which lines to leave alone. A Java v3 loop that appends string turns with `addUserMessage`, `addAssistantMessage`, or `addSystemMessage`, or appends whole messages with `addMessage` (a `Message` or `MessageParam`), needs no edits. Neither do `Message.toParam()` and `role()`. The guarantee for the three add methods covers their `String` form. In Go v2, the equivalents that carry over are the constructors `NewUserMessage`, `NewAssistantMessage`, and `NewBetaUserMessage`, together with `ToParam` on `Message` and `BetaMessage`.